Parameter rules for a Model Context Protocol (MCP) tool can be richer than a flat list. Conditions can be written with `if`/`then`/`else`, references with `$ref`, `$defs` and `$anchor`, and composition with `oneOf`, `anyOf`, `allOf` or `not` (keeping the branches to presence assertions like `required`, with `properties` declared at the root). The 2026-07-28 schema accepts these and every other standard JSON Schema 2020-12 validation or annotation keyword, provided the root still says `type: "object"`. They all go in the `inputSchema` field of the `Tool` definition.